**Setting tool permissions for a directory plugin's MCP servers**

An administrator who wants to control tool permissions for the MCP servers of an organization plugin in Claude Desktop on 3P does so in the managed configuration. This holds for plugins copied into the system-wide `org-plugins/` directory. The plugin's own server list, `.mcp.json`, is the wrong place for those permissions, since that file has no ability to set a `toolPolicy`.